**My plugin monitor starts in every session. Can it wait?**

*I assumed a Claude Code monitor only runs once somebody uses the plugin, but mine fires up the moment a session opens. Is that a bug?*

That is the default behavior. A monitor, the background shell command a plugin declares, has an optional `when` field, and leaving it out is the same as setting `"always"`. With that value Claude Code starts the monitor at session start, and also when the plugin reloads.

To delay it, set `when` to `"on-skill-invoke:<skill>"` and put a skill's name in place of `<skill>`. The monitor then stays off until the first time that skill runs. For example, `"when": "on-skill-invoke:deploy"` ties the start to the first run of the `deploy` skill.